**Q: I've reviewed plenty of writing for errors, but evaluating an AI's "thinking" is new to me. What do I actually look for in Claude's explanations?**

You are describing Process Discernment, the assessment of how an AI approached a task. Claude Academy's AI Fluency Framework Foundations course offers three questions to put to each explanation that Claude gives. First, does Claude follow logical reasoning in the explanation? Second, are there gaps in its analysis or thinking process? Third, does Claude make appropriate connections between concepts? In the course's exercise you answer them by drawing on your own expertise in the topic, so start with a subject you know well, such as photography, cooking or history.